`user->GetShareCanvas()` is the wrong route to a remote screen share in the Zoom Video SDK for Windows. The Zoom plugin in Anthropic's knowledge-work-plugins repository flags this as critical: share subscription differs from video subscription. Instead of going through the user object, the app must use the `IZoomVideoSDKShareAction` that the SDK passes to the `onUserShareStatusChanged` callback.

```cpp
// WRONG - Don't use user->GetShareCanvas() for remote share!
user->GetShareCanvas()->subscribeWithView(hwnd, ...);  // Won't work!
```